Marta maintains the internal systems of a recruiting agency. She wants her server to react whenever interviews held across the company's Zoom account begin or finish, with no recruiter having to click anything.

Her case matches Pattern 1 in "Retrieve Meeting Details and Subscribe to Events", a guide in the partner-built Zoom plugin for Claude (repository anthropics/knowledge-work-plugins). Pattern 1 is server-side webhooks over HTTP, in which Zoom sends events to an endpoint URL that the developer provides. The guide assigns it to account-level event monitoring and backend processing, which is what Marta is describing: work done on a server, covering the whole account. The plugin skills to use are `zoom-rest-api` → `webhooks`, in that order. The first retrieves meeting details, and the second handles the incoming events. Because webhooks are account-level, her handler filters events by meeting ID whenever only some interviews matter.